# Worked Example: Tracing the Styles of a Dashboard Header With Filters

Suppose a dashboard from the build-dashboard skill (`/build-dashboard`, in the Data Analyst plugin of Anthropic's anthropics/knowledge-work-plugins repository) has a title and this dropdown in its header:

```html
<div class="filter-group">
    <label for="filter-region">Region</label>
    <select id="filter-region" onchange="dashboard.applyFilters()">
        <option value="all">All Regions</option>
    </select>
</div>
```

**The page around it.** The body background is `--bg-primary` (#f8f9fa), its text color is `--text-primary` (#212529), and its font stack is `-apple-system, BlinkMacSystemFont, 'Segoe UI', Roboto, sans-serif`. The `.dashboard-container` is capped at `max-width: 1400px` and centered by `margin: 0 auto`. Cards lower on the page use `--bg-card` (#ffffff), and their labels use `--text-secondary` (#6c757d).

**The header.** `.dashboard-header` takes the dark `--bg-header` (#1a1a2e) with `--text-on-dark` (#ffffff) text. It is a flex row that wraps, and `justify-content: space-between` pushes the title and the filters apart.

**The label.** "Region" is drawn in `rgba(255, 255, 255, 0.7)`, a partly transparent white meant for a dark background.

**The select.** It receives a `rgba(255, 255, 255, 0.1)` background, a 1px border in `rgba(255, 255, 255, 0.2)` and `--text-on-dark` text. Date inputs share that rule.

**The options.** Each `select option` gets `--bg-header` as its background, so "All Regions" is white on #1a1a2e.

**At 768px or narrower.** Under `@media (max-width: 768px)`, the header and the `.filters` container both switch to `flex-direction: column`. The same breakpoint sets the KPI row to `repeat(2, 1fr)` and the chart row to `1fr`.